Saved logins in Claude encrypt every stored website password both at rest and in transit. At rest the encryption is AES-256-GCM, and each login has its own key, which Anthropic holds. Usernames are also encrypted with a key Anthropic holds. The "Ask every time" permission mode adds a second lock on the password, using a key that your passkey unlocks and Anthropic doesn't hold. Saved logins are in beta and rolling out gradually on Pro, Max, and Ultra plans in the US.